**Two 4.5 models in our config: which one is urgent?**

*I inherited a service that calls both Claude Sonnet 4.5 and Claude Opus 4.5 on the Claude API. Someone said "the 4.5 models are going away." Are both on the same schedule?*

No, they reached different stages a week apart. Claude Sonnet 4.5 is the urgent one: it was retired on the Claude API on November 30, 2026, and Anthropic recommended upgrading to Claude Sonnet 5.5. Claude Opus 4.5 was deprecated on November 23, 2026, an announcement that scheduled its retirement for January 22, 2027 and named Claude Opus 5.5 as the recommended migration target.

Both schedules are for the Claude API. If part of your service reaches these models through another platform, look up that platform's dates on the Model deprecations page.